**Claude apps gateway: the public IP check at sign-in**

The public IP check is a test that Claude Code applies when a user signs in to a Claude apps gateway, the gateway an organization deploys for its developers. If the gateway's hostname resolves to a public IP address, Claude Code refuses it, even when the internet can't reach that address. The reason is that a gateway can push settings to users' machines, including hooks that run shell commands. The check helps keep users from accidentally signing in to a malicious gateway on the public internet. Organizations should keep their own gateway off the internet too.